A team lead at a logistics company wants her developers' AI coding assistant to get more done on its own, yet she worries that loosening its leash will make their machines less safe. She asks whether those two goals have to conflict. Anthropic took up this question on October 8, 2025, in an article titled "Beyond permission prompts: making Claude Code more secure and autonomous". It introduced two Claude Code features built on sandboxing, which means setting boundaries inside which Claude can work freely. The first is a sandboxed bash tool, which runs shell commands within limits the user defines. The second is Claude Code on the web, which runs sessions in an isolated sandbox in the cloud. Anthropic designed both to give developers a more secure place to work while letting Claude run more autonomously and with fewer permission prompts.